**Q: Go and Rust clients here. Both set a computer use beta flag for the Claude API. What happens to that code under `computer_toolset_20260801`?**

It goes away. The toolset is sent with no beta header, so your requests stop carrying `anthropic-beta: computer-use-2025-11-24`, or `anthropic-beta: computer-use-2025-01-24` if you came from the `computer_20250124` tool.

In the Go SDK, remove `Betas`. In the Rust SDK, remove the `.add_beta()` call. The equivalents elsewhere are `Betas` in C#, `.addBeta()` in Java and `betas` in the other SDKs.

Deleting the flag is half of this step. The Messages API call also moves out of the beta namespace and onto the standard client. Ship it together with the other migration changes, because the earlier tool versions still require their beta header on every request.